Help articles for a home espresso machine brand are drafted by Claude. Reviewers send them back because "portafilter" becomes "handle" halfway through, or the cleaning section is absent. The team has a written style guide and runs no code in this workflow.

An Agent Skill, whose `SKILL.md` instructions Claude reads when relevant, can run a validation loop with that guide as the validator. Claude performs the check by reading `STYLE_GUIDE.md` and comparing the draft against it:

```markdown
## Content review process

1. Draft your content following the guidelines in STYLE_GUIDE.md
2. Review against the checklist:
   - Check terminology consistency
   - Verify examples follow the standard format
   - Confirm all required sections are present
3. If issues found:
   - Note each issue with specific section reference
   - Revise the content
   - Review the checklist again
4. Only proceed when all requirements are met
5. Finalize and save the document
```

The terminology slip falls under the first checklist item and the missing section under the third. Each gets noted with its section reference and revised, and saving waits until a repeat review finds every requirement met.